Priya dropped a new newsletter-sorting script into her mail assistant's folder, and it never fires. Her older scripts work as before, and the app started without crashing.

This matches how the email-agent demo in anthropics/claude-agent-sdk-demos (Claude Agent SDK, TypeScript) loads listeners, its event-driven scripts. Each file is imported dynamically and checked for two exports, `config` and `handler`:

```typescript
try {
  const module = await import(filePath);
  if (!module.config || !module.handler) {
    console.error(`Invalid listener ${filename}: missing config or handler`);
    return;
  }
  // Load listener...
} catch (error) {
  console.error(`Failed to load ${filename}:`, error);
  // Continue loading other listeners
}
```

A file missing either export is logged as invalid and skipped. A file that fails to import is logged too, and the other listeners continue loading. Priya should look for one of those two log messages and confirm that her file exports both names.